**Pull request feedback: "Swap partner key for ours in sandbox setup"**

The change edits the setup script for an agent on Claude Managed Agents (beta) that runs in a `limited` cloud sandbox:

```diff
- export ANTHROPIC_API_KEY="<key owned by the partner's organization>"
+ export ANTHROPIC_API_KEY="<key owned by our organization>"
```

**Requesting changes.** Our organization runs these sessions, which makes it the session's organization. Putting its API key, or one of its access tokens, where the partner's key was is not a safe fix. Calls that sandbox code makes with such a credential fall outside the agent's tool settings, approvals and budget. Move the call itself. The agent uses this result during the session, so a narrow custom tool, run by our application with its input checked, is the right home.

**On the argument that our key is already used elsewhere in the sandbox.** That is accurate, and the reason is the scope of the migration to move Claude API calls out of `limited` sandboxes. Its removal step deletes the API keys that other organizations own, and ours survives that step. It is still due to go: a separate job moves out the calls that continue to run on our keys, or on keys from organizations we have added as trusted, and then removes those keys. This diff would add one more call to that job.

**On the suggestion to store our key in a vault instead.** The separate cleanup includes vaults. A Claude key from our organization or a trusted one gets removed even when it is saved as a vault credential.

Please delete the export line and open a follow-up for the custom tool.